**Truncation signals from the advisor tool**

The advisor tool (`advisor_20260301`, beta in the Claude Messages API) reports a capped-out consult in two ways. The result block carries `stop_reason: "max_tokens"`, and the API appends a marker such as `[Advisor output truncated at max_tokens=2048.]` to the advice text, with your own cap as the number. The executor model, which requested the advice, receives the marker in its context. Your client can read it too when the advisor returns a plaintext `advisor_result`. Neither signal appears unless `max_tokens` is set on the advisor tool definition.